On every request, a Model Context Protocol (MCP) client that is willing to run language model generations for servers has to say so under protocol version `2026-07-28`. The declaration goes into `_meta`, under the key `io.modelcontextprotocol/clientCapabilities`, and in its basic form looks like this:

```json
{"_meta": {"io.modelcontextprotocol/clientCapabilities": {"sampling": {}}}}
```

This is the `sampling` capability, and declaring it is a **MUST** for clients that support the feature. That same protocol version marks Sampling as deprecated.